No single fix covers every case in which a Claude Platform organization fails to link to your cloud account in Anthropic's Verification Portal. One case may clear after a few minutes if the organization is new. Another needs an admin of the organization, or Anthropic support, because a different Verification Portal profile manages it. To tell them apart, read the wording that the portal returns after you use **Refresh** on the linked account, and choose the remedy that matches it.